Catering coordinators rely on an agent that drafts menus and looks up supplier stock through a tool. Whenever a reply seems unfinished, the code sends the identical request again, which rarely helps.

Resending ignores what the Claude API said about the stop. The response's `stop_reason` field gives the reason generation ended, and three of its values each come with their own next step:

| `stop_reason` | What happened | What the app does |
|---|---|---|
| `max_tokens` | The `max_tokens` limit was hit | Increase `max_tokens` or use streaming |
| `tool_use` | Claude wants to call a tool | Execute the tool and continue |
| `pause_turn` | The model paused, seen in agentic flows | Resume the turn |

For the catering agent, a menu that breaks off under `max_tokens` needs more room, a `tool_use` stop needs the stock lookup run, and a `pause_turn` stop needs resuming.